**Repeating the same financial analysis with Claude**

Some financial analyses come around again and again. There is no need to write a fresh prompt for Claude on each occasion. When a prompt delivers the result you wanted, keep a copy of it, and settle on one fixed layout for that kind of request so that later runs follow the same pattern. What you are keeping is a prompt template with a consistent, reusable structure.